**Q: We've built on Claude for a while, but one of our teams gets it through another company's platform rather than from Anthropic. Since it's still Claude underneath, I've been assuming Anthropic's terms govern that usage. Correct?**

That assumption needs fixing. When you access Claude via a third-party platform or service provider, the third-party platform's terms of service govern your use of Claude in those cases. For that team, the document to read is the other company's terms of service.

This is an exception to keep in mind alongside Anthropic's general rule for commercial products such as Claude for Work and the Claude API. Under that rule, Anthropic's Data Processing Addendum (DPA), which includes Standard Contractual Clauses (SCCs), is automatically incorporated into the Commercial Terms of Service and accepted with them.